**We turned on Enterprise Frontier Safeguards in one Claude Platform workspace, so I assume all our workspaces now get records of Anthropic staff access. Right?**

No. Access Transparency, the feature that records when someone at Anthropic views your data, turns on one workspace at a time. Enabling Enterprise Frontier Safeguards (EFS) in one workspace starts records for that workspace alone. The remaining workspaces produce no records unless Access Transparency is on for your entire organization, or gets turned on for them individually.

A separate case exists if you offer EFS to your own customers. Different Access Transparency rules then apply, but only within the organization that carries your customers' traffic.